**Showing readers the original wording behind a claim**

A reader checking an answer usually wants the document's own words beside Claude's version. Claude API citations supply both. Claude might write "water is essential" while the PDF actually says "Water is essential for life." The first string is Claude's wording and appears in the response block's `text` field. For the verbatim passage, the application looks inside the block's `citations` list and reads `cited_text`.